# Comparison: termination-review and wage-hour-qa

Two skills in the employment-legal plugin (anthropics/claude-for-legal) divide the work when a dismissal raises a wage question. The termination-review skill runs a checklist meant to catch, before the decision is final, the few terminations that are "lawsuits waiting to happen." By its own account it does not state the law, and it researches and cites jurisdiction rules and release consideration periods at each review instead of storing them. It also hands two jobs to `wage-hour-qa`.

| Question | termination-review | wage-hour-qa |
|---|---|---|
| Might this exempt employee be misclassified? | Raises the flag, gives the state's approximate exempt salary threshold tagged `[model knowledge — verify]`, and routes onward before termination | Runs the duties-and-salary test via `/employment-legal:wage-hour-qa` |
| How much back pay is at stake? | Does not compute it, whether for severance modeling, settlement posture or an exposure estimate | Supplies the regular-rate scaffold in Step 2a |

On the first question, termination-review tells Claude not to drop the flag because a title "looks managerial"; its reasoning is that misclassification claims rest on the premise that titles lie.

On the second, termination-review describes the Step 2a scaffold as follows:

- The regular rate includes the §207(e) inclusions: non-discretionary bonuses, commissions and shift differentials.
- The premium is 0.5× when straight time was already paid for the overtime hours, and 1.5× otherwise.
- Liquidated damages are added under §216(b).
- The statute of limitations under §255(a) is 2 years, or 3 years for willful violations.

Any back-pay figure carries the tag `[verify — consult wage-and-hour counsel before asserting or paying]`. The failure that the scaffold is meant to prevent, according to the skill, is a clean-looking wrong number.